**Removing a header with `omit` in the Python `anthropic` SDK 1.x: exact casing required?**

No. `omit`, the SDK's way of removing a header, matches names case-insensitively in 1.x. If a header was set as `X-Team`, omitting it under the spelling `x-team` or `X-TEAM` removes it just the same, so there is no need to look up how it was originally capitalised.

This is the same matching that 1.x uses for replacement. Headers coming from `default_headers`, `extra_headers`, `with_options(default_headers=...)` and the `ANTHROPIC_CUSTOM_HEADERS` environment variable are all merged by name with case ignored, and removal through `omit` follows that rule too.